"What could you take on for me this week?" is a good opening for someone unsure where to begin: Claude Duet, the proactive agent in research preview, responds with suggestions drawn from the person's own email and calendar, and the person picks which to keep. Another route is to type or say an unsorted to-do list in a single message; quick questions can get immediate answers and the other items become tasks. A cautious route is a single small job, which shows how Claude Duet behaves in the person's apps before it gets more.